**Three sources for finding history edits**

Finding the edits that break preserved thinking, the Claude API's binding of thinking blocks to earlier history on models such as Claude Fable 5.2, draws on three sources. In order of evidence, they are the API's own diagnosis, the diff of consecutive request bodies, and the harness code that builds requests. The diff and the code read are done first, because they show where to look before any money goes to replays. Once the API has named the shape of a break, the same two localize it to a line of code.